With Resumable Messages turned on, server-side fallback restarts text instead of continuing it. Server-side fallback is a beta feature of the Claude Messages API that hands a refused request to another model in the same call. When the handover interrupts the first model's text, the fallback model starts that text again from its beginning. It doesn't pick up at the point where the first model stopped.